Cloud platform listings for thinking budgets name up to four Claude models: Opus 4.5, Haiku 4.5, Opus 4.6 and Sonnet 4.6. The Claude API's Messages API names a fifth, marked available, that is missing from Microsoft Foundry, Google Cloud, Claude Platform on AWS and both Amazon Bedrock variants. That model is Claude Mythos Preview. A developer who wants extended thinking (the legacy `budget_tokens` setting with `thinking.type: "enabled"`) on it should plan on calling the Claude API.